**Q: Which kind of deployment was MCP's Multi Round-Trip Requests design tuned for? I'd have guessed long-running, stateful agents.**

It was tuned for the other case. SEP-2322, the Model Context Protocol proposal created on 2026-02-03, optimizes for ephemeral tools running in horizontally scaled, load-balanced services. Ephemeral tools accumulate no server-side state, like a weather app, whereas accessing an agent is the proposal's example of a persistent tool, which does accumulate state. Two observations drive the choice. The proposal states that the vast majority of MCP tools will be ephemeral, and that it is extremely common for tools to be deployed in a horizontally scaled, load-balanced service.